An architecture firm's developer has a search function that finds drawings and contracts. She wants to hand Claude pointers to the matching files rather than paste whole documents, and she needs to know what Claude will actually see of each pointer.

A custom tool in the Claude Agent SDK can put `resource_link` blocks in its result's `content` array. Claude receives each one as a text block containing three things: the link's name, its URI, and its description. A clear name and an informative description matter, since that text is what Claude reads about the file.

When Claude needs the content itself, a different block type fits. A `resource` block embeds the content, identified by a URI, directly in the result. Both types can appear in the same response alongside `text` blocks.